The `tres-erp-rule-suggestions` skill in the TRES Finance plugin for Claude Code starts its presync report export, a journal showing how current ERP rules map transactions to accounts, with a GraphQL `transaction` query. The format is `PRE_SYNC_JOURNAL`, the output is XLSX and the currency is `"usd"`. The two timestamp arguments bound the date range, and both are dropped when the export covers all time.

```graphql
query {
  transaction(
    timestamp_Gte: $startDate
    timestamp_Lte: $endDate
    limit: 20
    offset: 0
    currency: "usd"
    exportName: "pre_sync_journal_<date_range>"
    exportFormat: "PRE_SYNC_JOURNAL"
    outputFormat: XLSX
    excludeSpam: true
    onlyReady: true
    applyFilterToChildren: true
    ignoreFee: false
  ) {
    __typename
  }
}
```